**Q: Suspect parts already reached a customer. What does ncr-writeup do next?**

It drafts the escape notification, which is the notice to the customer. In the ncr-writeup skill of Anthropic's Claude for Manufacturing plugin, if containment on a nonconformance report (NCR) places any suspect parts at or past a customer, Claude is told to draft that notification as the immediate next output, with the required content and the contractual clock stated at the top. The step is chained straight off containment so that nobody has to remember it separately, under time pressure, against a 24 to 48 hour window. The skill's stated view is that "missing that window is a bigger problem than the defect."